**Which List Session Threads request fits your platform?**

List Session Threads, a beta endpoint of Claude Managed Agents, ends in the path `/v1/sessions/$SESSION_ID/threads` on all three platforms below. The host and the authentication differ. The endpoint accepts three optional headers: `anthropic-version` (a string), `anthropic-beta` (an array of `AnthropicBeta` values) and `anthropic-workspace-id` (a string). Every request here sends `anthropic-version: 2026-10-21` and `anthropic-beta: managed-agents-2026-04-01`.

**If you call the Claude API,** use `api.anthropic.com` and pass your API key as a bearer token:

```bash
curl https://api.anthropic.com/v1/sessions/$SESSION_ID/threads \
    -H 'anthropic-version: 2026-10-21' \
    -H 'anthropic-beta: managed-agents-2026-04-01' \
    -H "Authorization: Bearer $ANTHROPIC_API_KEY"
```

**If you use Claude Platform on AWS,** the region is part of the host name, and curl signs the request with your AWS credentials. This is the only one of the three requests that sends the `anthropic-workspace-id` header:

```bash
curl https://aws-external-anthropic.$AWS_REGION.api.aws/v1/sessions/$SESSION_ID/threads \
    -H 'anthropic-version: 2026-10-21' \
    -H 'anthropic-beta: managed-agents-2026-04-01' \
    --aws-sigv4 "aws:amz:$AWS_REGION:aws-external-anthropic" \
    --user "$AWS_ACCESS_KEY_ID:$AWS_SECRET_ACCESS_KEY" \
    -H "x-amz-security-token: $AWS_SESSION_TOKEN" \
    -H "anthropic-workspace-id: $ANTHROPIC_AWS_WORKSPACE_ID"
```

**If you use Google Cloud (Anthropic managed),** the project and the workspace go in the URL, the location is `global`, and the bearer token comes from `gcloud`:

```bash
curl https://claude.googleapis.com/v1/projects/$ANTHROPIC_GOOGLE_CLOUD_PROJECT/locations/global/workspaces/$ANTHROPIC_GOOGLE_CLOUD_WORKSPACE_ID/invoke/v1/sessions/$SESSION_ID/threads \
    -H 'anthropic-version: 2026-10-21' \
    -H 'anthropic-beta: managed-agents-2026-04-01' \
    -H "Authorization: Bearer $(gcloud auth application-default print-access-token)"
```

The workspace therefore appears in a header in the AWS request, in the path in the Google Cloud request, and nowhere in the Claude API request.